Scripts for a museum's audio tours are written by an agent that covers one exhibit after another. Its developer built a workaround for planning: stop the cheap model, paste the transcript into a second request to a smarter model, then feed the answer back by hand. He wants to delete that glue code.

The advisor tool on the Claude Messages API replaces it. The executor model doing the writing consults an advisor model mid-generation, and Anthropic runs the advisor server-side. The advisor reads the transcript and returns guidance in an `advisor_tool_result`, and the executor continues.

The request needs two additions. One is a tool of type `advisor_20260301`, with the advisor model, in `tools`. The other is the beta header `advisor-tool-2026-03-01`, which the Messages API requires for this beta feature. The two identifiers are written differently: the tool type uses an underscore and a compact date, while the header uses hyphens.